A plant manager reviewing machine-time data finds the cell column empty and some setup times missing, and asks whether the import broke. Both can be expected under the claude-for-manufacturing plugin's consolidated dataset contract. On the `routings` and `operation_actuals` tabs, `work_center` / `work_center_verbatim` is a required pair, so those two are always filled. The `cell` column is derived from the machine class to work center map in the Plant context; when no map exists it is null, and the report says so. The columns `actual_setup_hours` and `actual_run_hours` are null wherever the originating system lumps setup and run into a single figure. In that case `confidence_reason` states that the split between setup and run is unknown.